The Deny Spend Limit Increase Request endpoint, in the Claude API's beta organization API, treats already-resolved requests differently depending on their status. It is idempotent on `denied`: sending the deny call again for a request that was already denied leaves it denied. A request whose status is already `approved` cannot be denied this way, and the call returns HTTP 400. The endpoint is POST `/v1/organizations/spend_limit_increase_requests/{spend_limit_increase_request_id}/deny`.